**Checking a file's details from the shell with an API key**

With an API key in `ANTHROPIC_API_KEY` and a file ID in `FILE_ID`, one shell command fetches that file's metadata directly from the Claude API host, `api.anthropic.com`:

```bash
curl https://api.anthropic.com/v1/files/$FILE_ID \
    -H 'anthropic-version: 2026-10-21' \
    -H "Authorization: Bearer $ANTHROPIC_API_KEY"
```

Two headers accompany the request: one states the version `2026-10-21`, and the other passes the key after the word `Bearer`. The command invokes `GET /v1/files/{file_id}`, known as Get File Metadata.